A language-tutoring site built in Ruby sends its first prompt to Claude, but the loop meant to print the reply prints nothing. The developer wrote `block.type == "text"`, comparing against a string.

In the Anthropic Ruby SDK, a reply from the Claude API arrives as content blocks in `message.content`, and text blocks are picked out by comparing the type with the symbol `:text`. A basic request passes `max_tokens`, `messages` and `model` to `anthropic.messages.create`:

```ruby
anthropic = Anthropic::Client.new
message = anthropic.messages.create(
  max_tokens: 1024,
  messages: [{role: "user", content: "Hello, Claude"}],
  model: Anthropic::Model::CLAUDE_OPUS_5_6
)

message.content.each do |block|
  puts block.text if block.type == :text
end
```

The model can be named with a constant, as `Anthropic::Model::CLAUDE_OPUS_5_6` is here, or with a symbol such as `:"claude-opus-5-6"`. Once the check uses `:text`, the tutor's reply is read from `block.text`.